The lead engineer of a small game studio keeps a short inventory of the add-ons her team uses with Claude Code. A teammate has asked to add one that keeps personal jottings for each working session, and before she writes the entry she wants to know exactly what parts come with it.

The add-on is Session Notes, a plugin on the Claude marketplace that provides a private notepad for each Claude Code session, reached with `/notes`. Its marketplace page has a "What's included" list, which names the components a plugin ships with. For Session Notes that list holds a single item:

```
register.tsx    Hook
```

So the plugin consists of one component, the file `register.tsx`, and its type is given as a hook. Her inventory entry can read: Session Notes, one hook (`register.tsx`), with notes saved as a plain file on the user's computer and never sent to Claude.